**Q: Our Claude plugin lives in a private repo. Can I list it in Anthropic's plugin directory from there, and does the host matter?**

The host does matter. Anthropic's directory reads plugins from repositories on github.com, so the plugin folder, which holds your manifest plus any skills, MCP connectors, commands, or agents, has to go in a GitHub repository.

On visibility, the repository must be public before the listing goes live. A repository that stays private won't work for a live directory listing, so plan on opening it up. Since the contents become public and everyone who installs the plugin receives its files, check that no API keys or other secrets are in files such as `.mcp.json`.